**One round of tool calls isn't enough: writing the loop in Rust**

*My Rust code answers Claude's tool call once and prints the next reply. I figured that was the whole exchange, but sometimes the next reply is another tool request. What's the right shape?*

Loop on the stop reason. With the Anthropic Rust SDK (beta), continue while `reply.stop_reason` is `Some(StopReason::ToolUse)`. Each pass gathers every call's result into a `Vec`, appends Claude's reply and then the results as a user message, and sends the request again.

```rust
let mut reply = client.messages().create(&params).await?;
while reply.stop_reason == Some(StopReason::ToolUse) {
    let results = reply
        .tool_uses()
        .map(|call| {
            let GetWeather { city } = call.parse_input()?;
            Ok(call.result(format!("It's sunny in {city}")))
        })
        .collect::<anthropic::Result<Vec<_>>>()?;
    params = params
        .add_message(reply)
        .add_message(MessageParam::user(results));
    reply = client.messages().create(&params).await?;
}
println!("{}", reply.text());
```

Declare `params` as `mut`. `GetWeather` is your tool's input struct.